**Locating a server's "Hello" in the response**

A tool on a remote Model Context Protocol (MCP) server answered with the word "Hello". Through the Claude API's MCP connector (beta), that output arrives in the response that also records the call:

```json
{
  "type": "mcp_tool_result",
  "tool_use_id": "mcptoolu_014Q35RayjACSWkSj4X2yov1",
  "is_error": false,
  "content": [{ "type": "text", "text": "Hello" }]
}
```

Here the output is a single `text` block. An application that gets images from MCP tools, using the `mcp-client-2026-11-21` header, can find `image` blocks in `content` too. The enclosing block type is `mcp_tool_result`.